**Lookup list for Inference hooks `source.client`**

For Inference hooks (Claude Enterprise only), `source.client` gives the AI security server the kind of app in use:

- `"mobile"`: phone or tablet app
- `"desktop"`: desktop app
- `"web"`: browser page, a phone's included
- `"cli"`: command-line tool
- `"ide"`: code editor extension
- `null` or absent: unknown, or none of these

Prompt frames and tool call frames normally describe the app that sent the user's latest message. A file frame describes the app that uploaded the file.